**`CLAUDE_CODE_AUTO_MODE_SERVER=1` behind an LLM gateway**

`CLAUDE_CODE_AUTO_MODE_SERVER=1` is a Claude Code environment setting that turns on auto mode's server-side check when Claude Code runs behind an LLM gateway. Since version 2.1.319 it does so even when `CLAUDE_CODE_DISABLE_EXPERIMENTAL_BETAS` is set. One condition applies: if managed settings are what set `CLAUDE_CODE_DISABLE_EXPERIMENTAL_BETAS`, those managed settings must set the `1` too.

```bash
CLAUDE_CODE_AUTO_MODE_SERVER=1
```